**How subagent results reach the coordinator**

A coordinator agent that combines work from several specialists receives a differently structured report from each. In the Claude Cookbook's sales-proposal example on Claude Managed Agents (beta), those structures are written directly into the specialists' system prompts as JSON shapes. The pricing modeler is told to return `{"options": [{"name": ..., "structure": ..., "year_one_total": ...}, ...]}`, and the case-study picker is told to return `{"picks": [{"file": ..., "customer": ..., "why_relevant": ...}, ...]}`. Every prompt also names the channel that carries the report up to the coordinator, which is `send_to_parent`.